**Nudging an agent without scrubbing the transcript**

A spreadsheet-software company's Claude Opus 5.6 agent spends much of each ticket in builds and test suites. The developer scolds it after every command, then strips the scoldings from the history.

Anthropic's pattern for Claude API applications differs. Send the reminder below as a system message whenever a command takes longer than 15 seconds, at most once per minute, and leave every copy in the conversation history.

```text
One of your commands was slow. From now on, make slow commands finish sooner. Still run every test and check you normally would, just as often, including the slow ones. Split slow commands, such as test suites, into parts that don't depend on each other and run them at the same time in one tool call. When you write a script to check or measure something, make it finish in about a minute, unless you need a longer run to get a reliable answer. Don't save time in a way that could overload the computer, damage the user's project, or make the results less reliable. Before deleting something you didn't create, look at what it contains, and ask first if it holds anything the user didn't mention. Still ask for authorization when you normally would, and keep working if the user asked you to.
```

A 10-second lint sends nothing, a 40-second build sends one, and a second slow command within the same minute sends none. Anthropic's testing showed about 15 percent less average time at similar quality, with slightly higher cost.